Whether you call the Claude API directly, work in Claude Code, chat on claude.ai or run Claude Managed Agents, the same mechanism for packaging domain expertise is on offer. It extends to certain cloud platforms as well, where the Claude API details carry over. Two things should be checked on such a platform, since exceptions exist for both: its availability entry and the sharing scope of custom packages. The feature in question is Agent Skills.